**House rules for plugin authors on a Claude agent host**

This host runs sessions on Claude Fable 5.1 through the Claude API and replays `thinking` blocks. Under preserved thinking, the API checks that what preceded each block is unchanged, so plugins must change a session only by appending.

**Rule 1: Register early, or register as deferred.** Tools known at session start belong in the first request. A plugin that connects later does not push a regular tool into `tools`, because that causes `tool_set_changed`. The host appends its tool with `defer_loading: true`, a form that is safe while nothing references the tool, and then announces it with a `tool_addition` in an appended system message.

**Rule 2: Disconnecting does not delete.** When a provider drops or a permission is revoked, the definition remains in the array. The host sends a `tool_removal` block, and a call that still arrives gets an ordinary "not available" error. Some models, Claude Sonnet 5 among them, do not accept mid-conversation system messages, `tool_addition` or `tool_removal`.

**Rule 3: Startup, resume and reconnect hooks read from storage.** A hook that recomputes the system prompt and the tool list while `messages` stays the same causes `system_and_tools_changed` (kind `multiple`). A connector that lands on request 2 and alters both is the classic case. The stored prompt and tool text are replayed after restarts and across model switches.

**Rule 4: Declare who controls each file you supply.**

- Controlled by the developer alone: it may be sent in a system message.
- Something the user expects Claude to follow, such as their project instructions: it can be sent in a user message.
- A file or stored memory the user wouldn't expect Claude to trust: it goes in a `tool_result` block and nowhere else, starting with its first version.